**Q: I'm writing a wrapper for the call that removes a workspace from a telemetry destination. Do I have to make the version and beta headers required arguments?**

No. The Claude API's beta Remove a Telemetry Destination Workspace endpoint, `DELETE /v1/organizations/telemetry_destinations/{destination_id}/workspaces/{workspace_id}`, treats both as optional. `anthropic-version` is an optional string, and `anthropic-beta` is an optional array of `AnthropicBeta` values.

A typical request sets the version and leaves out the beta header, while authenticating separately:

```bash
-H 'anthropic-version: 2026-10-21' \
-H "Authorization: Bearer $ANTHROPIC_API_KEY"
```

Your wrapper does need the two path parameters, `destination_id` (`tdst_...`) and `workspace_id` (`wrkspc_...`), since they form the URL.